Yusuf, an operations engineer, wants a clock panel to open in the chat whenever an AI host checks his server's time, already filled with the value. His current workaround is a text reply containing a link to a separate status page.

`registerAppTool` fits. It is an MCP Apps helper for TypeScript that registers a Model Context Protocol tool with the `_meta.ui.resourceUri` field, which points to the tool's UI:

```typescript
import { registerAppTool } from "@modelcontextprotocol/ext-apps/server";

const resourceUri = "ui://get-time/mcp-app.html";

registerAppTool(
  server,
  "get-time",
  {
    title: "Get Time",
    description: "Returns the current server time.",
    _meta: { ui: { resourceUri } },
  },
  async () => {
    const time = new Date().toISOString();
    return { content: [{ type: "text", text: time }] };
  },
);
```

Here `server` is an `McpServer` from `@modelcontextprotocol/server`. Once the host calls `get-time`, the UI is fetched and rendered, and the tool result is handed to it upon arrival. Yusuf also registers a resource handler that serves the bundled HTML.